**Q: I assumed the data-visualization skill in Anthropic's knowledge-work-plugins data plugin is marked as something users invoke themselves. Is that right, and what is it meant for?**

**A:** No, it carries the opposite marking. The frontmatter, the block of metadata at the top of its `SKILL.md` file, includes these lines:

```yaml
name: data-visualization
user-invocable: false
```

Its description lists four situations it is meant for: building charts, choosing the right chart type for a dataset, creating publication-quality figures, and applying design principles like accessibility and color theory. The same description names the Python libraries involved, which are matplotlib, seaborn and plotly.